A board-game rules helper has become popular enough that its hobbyist author, Piet, feels every Claude API invoice. He has tried trimming prompts by hand and cannot tell whether a different model, a different setting or some mix of models would lower what each answered question costs.

Claude Platform collects this material on its Cost Optimization page. The page's name does not appear in the address, whose slug is `optimizing-for-cost-and-intelligence`:

```
https://platform.claude.com/docs/en/about-claude/models/optimizing-for-cost-and-intelligence.md
```

There Piet finds cost per task compared across effort levels and across models, which speaks directly to his per-question concern. The page also covers measured cost levers, the savings from caching and from batching, budget controls, and guidance on using more than one model. He can pick changes from those measured comparisons instead of editing prompts blindly.